**"Name the path that actually ran"**

"Name the path that actually ran" is a reporting rule in the design step of the rfq-to-quote skill, part of the Claude for Manufacturing plugin. Path B adapts a different prior part's model, while path C2 builds from the drawing. If a line classed as B was built from the drawing because the prior model was not there, Claude is told to report it as C2 with the reason, never as B. Labeling it B would tell the estimator that a prior part's proven geometry was reused when it was not.